Kofi, a backend developer, has been refactoring how the copilot-kit-ag-ui demo in Anthropic's claude-quickstarts repository sets up its agent. Before going further, he wants to confirm the server still knows about the agent, without calling Anthropic at all.

The demo's `verify` skill, its Claude Code instructions for checking changes end-to-end, gives a probe for exactly this. With the server started on port 8799 using stub IDs, Kofi requests:

```
GET :8799/api/copilotkit/info
```

The response lists the registered agents. That confirms the agent id and the class registration, and it does so without an API call, so the placeholder key `sk-ant-test` used in the stub setup is enough. If Kofi's refactor left the registration intact, the agent appears in that list. Whether a run request reaches Anthropic is a separate probe on a different endpoint.